In its treatment of the MVP (minimum viable product) stage, Anthropic's Founder's Playbook lists four challenges for founders of AI-native startups. They are agentic technical debt, falling for false product-market fit, zero-friction scope creep, and being "insecure by inexperience." The guide calls speed and judgment the founder's "prime directives" at this stage and says the challenges center on building the right thing, the right way, fast enough to matter, without cutting corners that cost the founder later.